# Design note: a failure dashboard for Claude requests

**Goal.** Show how often our Python service's calls to the Claude API fail and why, using the OpenTelemetry spans that the anthropic SDK emits. Tracing is in beta, and attributes can change between versions, so the queries need rechecking when we upgrade.

**Separating the two span sources.** Our backend labels the SDK's spans by the `service.name` resource attribute on our tracer provider, the object that creates spans:

```python
provider = TracerProvider(resource=Resource.create({"service.name": "otel-cookbook"}))
```

Spans generated inside Anthropic by the Claude API arrive as "claude-platform". They come only for the Claude API and only through a destination registered in the Console. The dashboard filters on our own service name so that it counts the SDK's view of each call.

**Defining a failure.** A span with status `OK` belongs to a call that returned, and one with status `ERROR` to a call that raised. We count `ERROR` spans and group them by `error.type`:

| Group | Example `error.type` values |
|---|---|
| API error type | `rate_limit_error`, `overloaded_error` |
| HTTP status | `502` |
| Transport failure | `connection_error`, `client_timeout_error` |

**What the drill-down can display.** Our clients run with `content_mode` set to `metadata_only`. In that mode a span includes identifiers, timing, token counts, and the names and descriptions of our tools and agents. It excludes prompts and responses, so the dashboard has no panel for message text. For follow-up we display `anthropic.request.id`, the value of the `request-id` response header, which is the identifier to quote to support.